**`after_id` and `before_id` cursors**

`after_id` and `before_id` are the pagination cursors of `GET /v1/compliance/activities` in the Claude Compliance API. `after_id` takes the `last_id` from the latest response and fetches the next page; `before_id` takes that response's `first_id` and fetches the previous page. What counts as "next" and "previous" follows the sort direction set by `order`. Both values are opaque strings: do not parse or interpret them, since their format may change without notice.

```
GET /v1/compliance/activities?after_id=<last_id>
GET /v1/compliance/activities?before_id=<first_id>
```